`read:compliance_user_data` is a scope that a Compliance Access Key can carry for use with Anthropic's Compliance API. A key with this scope is what the Claude changelog says to use for looking up a name from the ID that appears on an activity. The instruction comes in the entry announcing that Compliance API transcripts of Claude for Microsoft 365 sessions are generally available.